Secret credentials never appear in the Compliance API's records of GHE or self-managed GitLab configuration updates; the record says whether a credential was replaced and nothing more about it. Settings that an update left untouched get no previous/new field pair, since those pairs exist only for settings that changed. The two activity types in `GET /v1/compliance/activities` that behave this way are `ghe_configuration_updated` and `gitlab_configuration_updated`.